**Where to click when an API question needs the Support team**

A Claude API user who needs to get in touch with Anthropic has a choice of two starting points, and either one leads to the Support team. From a Claude Console account, the path runs through the user's initials in the lower left corner and then "Get help." From the Claude Help Center, the thing to click is the message icon at the bottom right.